Dynamic workflows, a beta feature of Claude Managed Agents, let an agent write a script that starts many agents, and a self-hosted server runs that script in the background as a workflow run. With the default `scheduler.max_concurrent_turns`, each server runs up to 128 workflow agents at once. If your runs often get close to that number, allocate 4 vCPUs and 8 GiB of memory to each server. Use of the Files API calls for 1 GiB more.